Architects upload floor-plan scans to a C# application that marks doors and windows, then chat about changes. Its size limits, the threshold for condensing long chats and the math that maps marked points onto the scan were all calibrated on Claude Opus 4.6. The next model is Claude Fable 5.2.

Those numbers need measuring again for code from Claude Opus 4.6 or earlier. The same text can take more tokens on Claude Fable 5.2, so recount the prompts first. Then revisit any compaction triggers, here the condensing threshold, along with the output cap. That cap is `max_tokens` in the API, spelled `MaxTokens` in the C# and Go SDKs and `maxTokens` in Java and PHP.

Images come with higher resolution and a higher token cost, which the budget for each scan should reflect. The code that rescales coordinates needs updating as well.